Out of the box, Claude Code and its sandbox share one ripgrep (`rg`) binary, namely the copy bundled with Claude Code. Setting `USE_BUILTIN_RIPGREP` to `0` is the exception that moves Claude Code off the bundled copy, and the sandbox follows along. This sharing is what happens whenever `sandbox.ripgrep`, the user or managed settings key for naming a separate binary for the sandbox, has no value.